# Design note: controlling input for a bug-report agent on the Claude API

**Context.** The agent reads bug reports with screenshots, fetches linked web pages, uses tools from several MCP servers, and answers counting questions over a CSV export. Most agent requests hold tokens that never affect the answer, and cutting them seldom hurts quality. Claude Platform groups the remedies into input trimming and context lifecycle management (context editing and automatic compaction). This note covers input trimming and data files.

**Screenshots and web pages.** We resize images before sending them, and we rely on dynamic filtering in the web fetch tool to keep boilerplate out of fetched pages. Anthropic's issue-triage measurements, made on an earlier Claude model with caching on, found that image resizing and tool search lowered cost further on a 20-report run and on a longer one.

**Tool catalog.** Every attached definition is input on each turn, and a few MCP servers reach the hundreds. We mark the extras `defer_loading` behind tool search, so their definitions load on demand. The motive is cost. In a triage test on an earlier Claude model, a run with everything loaded went from $0.55 to $1.02 as the catalog reached 502 tools, while deferral held it near $0.56. Accuracy was comparable both ways, with no wrong tool calls.

**CSV export.** The file is uploaded through the Files API and queried with code execution.

*Rejected alternative: pasting the rows.* On 25 aggregate questions over a 1,862-row CSV, without prompt caching, pasting added about 91,000 input tokens per request, and Claude Sonnet 5 got 7 right for $5.01. With upload and code execution it got all 25 for $0.40, about one twelfth as much. Claude Opus 5 behaved the same way.